Breaking out at the first idle is premature when a Claude Managed Agents (beta) session uses dynamic workflows, because a paused run can still be open while the session is idle. An empty run set proves nothing alone either, since the idle may have another stop reason, such as `budget_reached`. The client therefore joins two conditions on one `session.status_idle` event: no open run, and stop reason `end_turn`. TypeScript writes this as `if (openRuns.size === 0 && event.stop_reason.type === "end_turn") break loop;`, and Python as `if not open_runs and event.stop_reason.type == "end_turn": break`.